Writing `pickle` into a file suggests unsafe deserialization, while `document.write`, `.innerHTML =`, and `dangerouslySetInnerHTML` point to DOM injection. Calls such as `os.system`, `child_process.exec`, `new Function`, and `eval(` execute code dynamically. Changes under `.github/workflows/` carry a different risk, since workflow files can grant repository-level permissions. When Claude makes any of these edits in Claude Code with the security-guidance plugin installed, the plugin's per-edit pattern check flags it. Those four categories are examples, not the full set of patterns.